# Worked example: following an unexpected balance change through TRES Finance reports

Suppose an accountant notices that a wallet's fiat value in TRES Finance has fallen. This walk-through uses reports as described in the catalog of tres-report-advisor, a skill in the TRES Finance plugin for Claude Code. (T) means token units and ($) means fiat value.

The accountant starts with Balance Trends (`BALANCE_TRENDS`), a Balance Report that sets the current snapshot against the previous data collection cycle. It offers the Asset Balances pivot tabs (By Asset, By Wallet, By Platform, By Position, Cost Basis) and a 40-column raw_data tab. Four added columns hold the comparison: Previous Amount (T), Previous Fiat Value ($), Amount Change (T) and Fiat Value Change ($). The catalog lists anomaly detection and price impact analysis among its uses, along with daily monitoring and board reporting. Here Amount Change (T) is negative, so the token quantity itself moved.

Next comes Asset Roll Forward (`ASSET_ROLL_FORWARD`), a Reconciliation Report with an Overview tab and 19 raw_data columns, also used for month-end reconciliation, treasury reporting and auditor deliverables. It shows Open Balance, Inflows, Outflows, Fees, Close Balance and Internal Transfers in token units. The accountant filters the boolean Safety Check to False, the catalog's method for discrepancy investigation.

That report is a summary without individual transaction dates, so the accountant also exports the Transaction Ledger for transaction detail.

If an internal transfer is involved, Cost Basis Inventory (`COST_BASIS_INVENTORY`) can verify that it is paired correctly. This Cost Basis Report shows, by sub-transaction, how acquisitions build the cost basis stack. Its one 11-column raw_data tab includes TX Hash, Sub TX Index, Acquisition Date, Quantity, Unit Cost, Total Cost, Is Taxable and Is Internal Transfer. It also verifies that all acquisitions are tracked and follows non-taxable inflows.